Bankers who need tools for equity research, valuation, presentations, and deal materials can find a plugin built for those four areas in Anthropic's financial services repository on GitHub. The repository is anthropics/financial-services, and the folder to open is `plugins/vertical-plugins/investment-banking`. That folder holds the Investment Banking Plugin, one of the repository's vertical plugins, which bundle skills, slash commands, and data connectors by financial services vertical.